A film studio's editor says a colleague shared a homemade shot-list plugin with her, yet she cannot use it. The IT developer looks it up, sees her listed, and wants to repair the entry by script.

For a member-owned plugin in Claude Enterprise, access comes from shares. The owner creates them in claude.ai, for every member, a group, or named members. The Plugins API lists them with `GET /v1/organizations/plugins/{plugin_id}/shares` (Enterprise Admin API key, `read:plugins` accepted) and cannot change them, so any edit goes through the owner.

Being listed does not prove access. If the organization has turned off a kind of sharing in its claude.ai settings, shares of that kind stay in the list but give no one access while the setting is off. The list does not reveal whether it is off, so the developer checks the claude.ai settings next.